The fields shown in the Claude Console's OpenTelemetry destination form change with your observability platform. For a listed platform, the Console collects platform details such as an API key, and it doesn't ask for the **OTLP endpoint URL**, **Request headers**, or **Traces endpoint URL**. An unlisted platform is entered as **Custom**. The field that controls this choice is **Provider**.